Beatriz administers her company's AWS account and has prepared an IAM role that she wants a new agent to run as. Managed Agents, in beta on the Claude API, supports this through the `execution_identity` parameter of Create Agent (`POST /v1/agents`), which names the execution principal for the agent's runs.

She passes an object with `type` set to `"aws_role"` and `role_arn` set to the role's ARN, a string of at most 2048 characters:

```http
POST /v1/agents
anthropic-beta: managed-agents-2026-04-01

{
  "name": "inventory-agent",
  "model": "claude-opus-5-5",
  "execution_identity": {
    "type": "aws_role",
    "role_arn": "arn:aws:iam::123456789012:role/my-agent-runner"
  }
}
```

Beatriz replaces the sample ARN with her own. If she left `execution_identity` out or sent null, the agent would store the default principal, the Anthropic-managed service account.